**In the Claude PHP SDK, I figured my tool's closure could hand back an associative array of results and the tool runner would sort out the format. Is that right?**

Encode it as a string first. With the PHP SDK's tool runner (beta), the helper that runs tools and passes their output to Claude, the `run` closure of a `BetaRunnableTool` can take its input as an array and give back a string. Structured results go through `json_encode`, and numbers get a `(string)` cast. These are the `run` arguments for two different tools:

```php
// Structured data
run: fn (array $input): string => json_encode([
    'temperature' => '20°C',
    'condition' => 'Sunny',
]),

// A number
run: fn (array $input): string => (string) ($input['a'] + $input['b']),
```

Parameters are read by key, as in `$input['a']`. The string that the closure returns becomes one text content block.